**Q: I've always started Claude's reply for it by adding a partial assistant message at the end of the conversation. I assume that carries over when I move my agent to Claude Opus 4.6?**

It does not carry over. The technique you describe is called prefilling, and Claude Opus 4.6 does not support prefilling assistant messages. Any code path in your Claude API integration that writes the opening of the assistant's turn has to change before you switch to this model.

Claude Opus 4.6 launched on February 5, 2026 for complex agentic tasks and long-horizon work, so it is aimed at the kind of agent you are running. While migrating, review your thinking settings too: adaptive thinking is recommended for Claude Opus 4.6, and manual thinking with `budget_tokens` is deprecated.